A developer's diagram tool saves feedback text, but a note such as "add retry logic" is unclear once it is separated from the box it was written on. The code map template of the playground skill, in the Playground plugin of Anthropic's claude-plugins-official repository, says comments should include their component context. Each comment is pushed onto `state.comments` as an object with five fields. The `id` comes from `Date.now()`, `target` holds the node's id, `targetLabel` its label, `targetFile` its subtitle (the file path), and `text` holds what the user typed.

```javascript
state.comments.push({
  id: Date.now(),
  target: node.id,
  targetLabel: node.label,
  targetFile: node.subtitle,
  text: userInput
});
```

The saved note thus carries the component's name and file along with the feedback.